Two engineers at a ferry operator want to run the agent behind their crew-rostering tool on company machines, with the server and its data store in their own hands. One of them has a Claude Console login but can't find a way in. The other remembers that the company's analytics group, which works in a different Console organization, already runs such a setup.

What they want is self-hosted Claude Managed Agents, where the operator runs the server, its database, and the sandboxes for the agent's tools. It isn't open by default. The route in is a request to the company's Anthropic account team.

There is a shorter path for anyone who already belongs to a Claude Console organization that has access. That person signs in at https://platform.claude.com and switches to that organization. An engineer who isn't a member of such an organization goes through the account team.